# Briefing: What the Integration Status Report Contains

The Status Report mode (Mode 3) of the integration-management skill, which belongs to the corporate-legal plugin in Anthropic's claude-for-legal repository, summarizes post-closing legal work on an M&A deal by reading the current state of the deal's tracker.

```
/corporate-legal:integration-management --report [--deal [code]]
```

**Opening notice.** A work-product header comes first, followed by this warning: "This status report is derived from the purchase agreement, diligence findings, and post-closing integration records. It inherits their privilege and confidentiality status — distribution beyond the privilege circle can waive privilege. Confirm the recipient list before sending."

**Executive summary.** A paragraph of 2-3 sentences gives the overall status, the biggest risk and the key win since the last report.

**Required Consents.** These are the counterparty consents listed in a schedule of the purchase agreement. The report states their deadline and the number of days remaining, then counts them under five headings: obtained, in negotiation, outreach sent, not started and refused. A counterparty whose deadline is approaching and who has not responded to outreach is marked at risk. A refusal is marked as a purchase agreement obligation not met, with the direction to escalate to outside counsel.

**Contract assignment.** Progress is broken out by tier, from Tier 1 to Tier 4.

**Workplan.** Items that legal owns are grouped as overdue, due this week, or completed since the last report.

**Blockers and decisions needed.** Blocked items show what they are blocked on and an owner, while open decisions show a recommended option.

**Key dates.** The list of upcoming milestones and deadlines includes the date on which rep survival expires, meaning the end of the survival period for representations and warranties. That entry carries a prompt to confirm that no indemnification claims are pending.